Hand-written code in the Anthropic SDK for Java can spell out fields, variants or names that the generated code also holds. Where leaving one member out of that list would cause a bug, the list needs what the review guide calls a "tripwire test". Without that test, the reviewer raises an Important finding, following REVIEW.md in the anthropics/anthropic-sdk-java repository.